**Which endpoint modifies an existing organization API key in the Claude API?**

Use the Update API Key endpoint: `POST /v1/organizations/api_keys/{api_key_id}`, called on `https://api.anthropic.com`. The method is POST. You choose the key to change through the `api_key_id` path parameter, a string holding that key's ID, so the ID belongs in the URL and the changes you want belong in the JSON body.

With the ID stored in a shell variable, the full URL looks like this:

```bash
https://api.anthropic.com/v1/organizations/api_keys/$API_KEY_ID
```

The endpoint acts on a key that already exists and returns the `APIKey` object when the call succeeds.